Daniel runs a timer in his Go monitoring tool that fetches one session thread's events again and again. He would rather receive them as a stream. His first attempt, written as `stream, err :=`, fails to compile, and his test server matches the wrong URL.

The fitting call in the Anthropic Go SDK is the beta method `client.Beta.Sessions.Threads.Events.StreamEvents`. It returns one value and no separate error:

```go
var params anthropic.BetaSessionThreadEventStreamParams // fill in before calling
stream := client.Beta.Sessions.Threads.Events.StreamEvents(ctx, threadID, params)
```

Here `stream` has the type `*ssestream.Stream[anthropic.BetaManagedAgentsStreamSessionThreadEventsUnion]`. The endpoint is GET /v1/sessions/{session_id}/threads/{thread_id}/stream. That path ends in /stream, unlike the session-level stream at /v1/sessions/{session_id}/events/stream, so Daniel's test route must not use /events/stream for threads.